**Q: New to Zoom webhooks here. My endpoint got an event called endpoint.url_validation and I have no idea what I'm meant to send back. Help?**

That event is Zoom's URL validation challenge, and handling it correctly is step 3 of the webhooks preflight runbook in the Zoom plugin from Anthropic's knowledge-work-plugins repository. When a request arrives with `event = endpoint.url_validation`, take the value in `payload.plainToken` and hash it with your webhook secret. That computed value is the `encryptedToken`. Your handler then returns both values exactly: the expected `plainToken` and the computed `encryptedToken`. The runbook places this check after endpoint reachability and signature verification, and before confirming your event subscription setup.